**Briefing: Seasonal Preparation with Bulk Edit Listings for Etsy**

*Subject.* The Bulk Edit Listings for Etsy plugin for Claude, and the parts of it a seller would use when readying many listings for a season.

*Connector.* The plugin comes with a connector called Makebox, whose address is mcp.makebox.ai.

*Tags and materials.* Seasonal tags are a stated use of the bulk-edit-tags skill, along with putting one tag or material on several listings. The skill can do three things across many Etsy listings: add tags, clear all the tags they have, or set materials. The seller gets a preview and gives approval.

*Timing.* When a bulk change should happen later or overnight, the schedule-bulk-edit skill takes a day and time and plans the change to go live then. The kinds of change it schedules are price, tag and attribute changes, so seasonal tags can be lined up in advance. Planned changes can be shown and cancelled through this same skill.

*Shipping.* A seller who also wants to change shipping, fix postage or switch the shipping profile on many listings uses change-shipping-profile. It transfers several listings to another delivery profile. What it shows first is the set of rates that buyers will pay.